**What the sandbox could read outlives the sandbox**

Code that got hold of the server API key is able to unpause agents on a self-hosted Claude Managed Agents server, so stopping its sandbox isn't the end of the work. List every credential within the sandbox's reach, for instance the environment key used by a worker that polls for work. Each one gets revoked and replaced. This credential step closes the regular sandbox stop and the procedure for a `Terminating` pod alike.